Fifteen platforms are within reach of one social media automation skill in the Claude marketplace. Discord, Slack and Telegram are among them, along with Bluesky, Mastodon, Threads and Tumblr. YouTube, TikTok, Pinterest, Instagram and Facebook also appear, and X, Google Business and LinkedIn (profiles and pages) complete the count. The plugin whose listing names these 15 is iHatePosting, a skill for the iHatePosting CLI.